**When Zoom Contact Center docs, snippets and callbacks disagree**

A developer working with Zoom Contact Center may find that the docs and the generated references give an API different shapes, or that an older snippet uses an outdated method signature. Events may also be named or styled differently from one product surface to another, and a deprecated callback may survive for backward compatibility after a newer signature has replaced it. The partner-built Zoom plugin in the anthropics/knowledge-work-plugins repository collects these four cases as known drift patterns in its Contact Center versioning notes.